# Seeing a limit before reaching it in Claude Desktop

An LLM gateway that enforces a budget or spend limit has two moments at which to inform a Claude Desktop user. At the limit, the app can display the gateway's own message. Earlier, the gateway can warn users in its own words or show them their limits, which is the subject here.

Limits appear in two places. **Settings > Usage** lists the user's own limits with the share used, the reset time, and the spend. A notice above the message box appears when the user comes close to a limit.

In Claude Desktop 20.3155.0 or later, the starting point of the notice depends on the kind of limit:

| Limit | Notice appears from |
|---|---|
| 5-hour | 90% |
| Weekly | 75% |
| Spend | 75%, and again from 95% |

Consider a user at 80% of the 5-hour limit, 78% of the weekly limit, and 91% of the spend limit. The 5-hour share is below its 90% mark, while the other two marks are passed. The notice covers the limit that the user is closest to, which is the spend limit. Versions before 20.3155.0 treat all limits alike, with a notice from 75% and again from 95%.

How much work the gateway must do depends on its type. A Claude apps gateway that sets a spend limit needs no further setup. Every other gateway has to answer the usage request, the call through which Claude Desktop asks for a user's limits. Support also varies with how users authenticate: with a static API key or the `x-api-key` auth scheme, the app doesn't request limits.